**Textbook passage: from a sketched response format to a Pydantic schema for Claude**

Designers of a web API often begin with a sketch: every reply carries a status word, a data object, possibly some errors, and a little metadata. When Claude is the one writing that reply, the sketch can be turned into a schema. Structured outputs, a stable feature of Claude Platform, make Claude's response follow a JSON schema included in the request, and producing an answer in the format of an API response is one of their uses.

With the Anthropic Python SDK, the translation proceeds field by field into Pydantic classes:

```python
from pydantic import BaseModel


class Payload(BaseModel):
    message: str


class APIError(BaseModel):
    code: str
    detail: str


class Metadata(BaseModel):
    request_id: str


class APIResponse(BaseModel):
    status: str
    data: Payload
    errors: list[APIError] | None = None
    metadata: Metadata
```

The status word is a single value, so it becomes a plain `str`. The data object and the metadata each have inner structure and receive classes of their own: `Payload` with `message`, and `Metadata` with `request_id`. Errors can number more than one, which calls for a list, and every entry is an `APIError` pairing a `code` with a `detail`. A single model can thus hold strings, nested objects and a list of nested objects side by side.

The word "possibly" in the sketch shows up on one line only. `errors` is typed `list[APIError] | None` and defaults to `None`, whereas `status`, `data` and `metadata` have no default values.

The finished class is passed as `output_format=APIResponse` to `client.messages.parse`, with a supported model such as `claude-opus-5-6`, and the result is read from `parsed_output` on the object that comes back.